# Briefing for operators: when Claude Code's plugin analytics stay silent

**Subject.** The `telemetry` mod is a plugin built into Claude Code. It lets built-in and official plugins record events as first-party analytics rows, sent in batches.

**It follows the CLI's own off-switches.** Wherever the CLI's analytics are off, the mod sends nothing. The cases are:

- `DISABLE_TELEMETRY`, `CLAUDE_CODE_DISABLE_NONESSENTIAL_TRAFFIC` or `DO_NOT_TRACK` is in effect;
- the session is a test run;
- the session uses a third-party provider (Bedrock, Vertex, Foundry and kin) that the host does not manage;
- the session is on a cloud gateway, whether by the environment's switch or by the managed policy's login pins;
- the deployment has its own OAuth URL.

**The check is repeated.** The mod reads each switch through `$.env` and `$.settings` ahead of every batch. A session that begins on first-party access and later moves to a third-party provider or a gateway therefore sends nothing further. Failure to read the switches also results in nothing being sent.

**Sensitive variables are reduced.** When rows do go out, they describe the environment. A variable whose value is a secret, or names a person or a host, is read for whether it is set and for nothing more. The shell appears only as its basename, taken from a closed list.

**An operator's collector is a separate path.** Each entry names its destination with `to`. The mod handles `anthropic`, which is the default. An entry addressed to `collector`, the telemetry collector that an operator configured, is passed on beneath the mod untouched, regardless of which plugin made the call. No row ever contains the `to` field itself.